An assistant for scheduling outdoor film shoots answers Claude's first weather request, then prints whatever comes back. When Claude asks for another lookup, the Rust program ends without the final schedule.

The fix in the Anthropic Rust SDK (in beta) is to loop while the stop reason is `StopReason::ToolUse`. Each pass collects the results of all tool calls into a `Vec`, appends Claude's reply and the results to the parameters, and sends the request again. `GetWeather` is the struct defining the tool's input.

```rust
let mut reply = client.messages().create(&params).await?;
while reply.stop_reason == Some(StopReason::ToolUse) {
    let results = reply
        .tool_uses()
        .map(|call| {
            let GetWeather { city } = call.parse_input()?;
            Ok(call.result(format!("It's sunny in {city}")))
        })
        .collect::<anthropic::Result<Vec<_>>>()?;
    params = params
        .add_message(reply)
        .add_message(MessageParam::user(results));
    reply = client.messages().create(&params).await?;
}
println!("{}", reply.text());
```

`params` is declared with `let mut`, and the results travel in a user message.